`claude-3-5-sonnet-20240620` and `claude-3-5-sonnet-20241022` are the two Claude Sonnet 3.5 models, and they followed an identical schedule. Anthropic deprecated them on August 13, 2025 and retired them on October 28, 2025, dates that apply to Anthropic-operated platforms such as the Claude API. Retired means no longer available: on the Claude API, the Messages API returns a 404 `not_found_error`. Whichever of the two an application used, Anthropic's recommended replacement is the same model, `claude-sonnet-5-5`.